With three minutes left before a family arrives, an advisor can read only a few lines. He has the chat reply on his phone and the briefing on his desk, and wonders which to pick.

Either opening serves. In the prep doc from the `/pre-meeting` skill of the Claude for Financial Advisors plugin, the Executive Summary is the same summary that the chat reply opens with, not a second one written for chat. It runs two or three sentences and covers where the household stands and what the meeting is likely to turn on. Each risk, drift, allocation or concentration figure in it is framed as within or outside the reference that the doc's Data Note names, or marked "no stated reference on file". It makes no call on whether the portfolio suits the household.